**Restoring a backup: shouldn't the main encryption key be the old one?**

*My self-hosted Claude Managed Agents server logs `sealed under a different encryption key` after a restore. I assumed that the backup-era key belongs in the main variable.*

The backup-era key belongs in the retiring variable. Set both like this:

- `CMA_STORE__CREDENTIALS_ENCRYPTION_KEY` always holds your newest encryption key, for a restore and a redeploy alike.
- `CMA_STORE__CREDENTIALS_ENCRYPTION_KEYS_RETIRING` depends on the operation. When restoring, put in the encryption key that the server was using when the backup was taken. When redeploying the old release, copy the new release's value, provided it has one.

Edit the `cma-server-keys` Secret on Kubernetes or the old `.env` on Docker Compose, and then start the old server again.